After a chat is deleted through the Claude Enterprise Compliance API, its code artifacts remain, while its other artifacts go away with the chat. Code artifacts, for example Claude Docs documents, are themselves among the things a key can delete, along with files, projects and project documents. The Enterprise Admin API key scope for all these deletions is `delete:compliance_user_data`, usable only while the Compliance API is on.